Marcus is a data analyst who highlights lines of a script as he reads, the way other people follow a page with a finger. Using Claude Code in VS Code, he kept finding that whatever he had highlighted went along with his question, even when the question concerned a different file. His workaround was to click an empty spot in the editor before every message.

The Claude Code extension for VS Code has a setting for this. Version 2.1.300 (October 14, 2026) added `claudeCode.attachSelection`, which is used to stop text selected in the editor from being added to your messages. Marcus can adjust `claudeCode.attachSelection` once and keep highlighting as he reads, without clearing his selection before he writes to Claude. The setting was added for VS Code specifically.